# Decision guide: which managed settings a remote machine needs for Claude Desktop SSH sessions

Managed settings are the Claude Code settings that an organization deploys. When Claude Desktop runs Claude Code over SSH, Claude Code reads the remote machine's managed settings. Answer each question for every remote machine, because several can apply at once.

**Do you want to enforce hooks?** Set hook policy in managed settings on the remote machine. Users' computers are the wrong place for it.

**Do you deliver server-managed settings, or does the machine have a mobile device management (MDM) policy for Claude Code?** By default, Claude Code picks one managed source by rank and ignores most keys in lower-ranked ones. If every source should apply, set `managedSourcesBehavior` to `"merge"` in the highest-ranked source that you deploy, after confirming that merging is safe for your sources. Repeat the key in the machine's MDM policy if there is one, because a session can run without your server-managed settings.

**Does the machine have neither a managed settings file nor an MDM policy yet?** Include `parentSettingsBehavior` set to `"merge"` in the settings that you add. Otherwise, limits that come from Claude Desktop's own policies can stop applying in Claude Code. Sessions governed by server-managed settings take this key only from those settings.

**Must sessions load your server-managed settings?** Set `forceRemoteSettingsRefresh` to `true` and `allowedProviders` to `["anthropic"]`, in the machine's Claude Code MDM policy if it has one, or else in its managed settings file. Both keys also affect Claude Code started in a terminal on that machine. They leave one gap: a session whose credentials don't fetch your settings can still start.